Claude Science (beta) began its move into Claude in stages that depended on the plan. Anthropic's changelog entry of December 2, 2026 said the change was rolling out first to the Pro, Max, and Ultra plans. Team and Enterprise plans were to follow after those three.